**Reporting a question the user did not answer**

A question from the AskUserQuestion tool may be skipped, answered in chat instead, or dismissed. Since version 0.3.312, a host built on the Claude Agent SDK for TypeScript can record these cases for each question as `skipped`, `replied_in_chat` or `dismissed`. First check that `system/init` lists `ask_user_question_unanswered_v1`, and leave the field out if it does not. The value goes in that question's `annotations`, under `unanswered`.